**Q: I assumed the knockout step in the ip-legal clearance skill is where it hunts for existing registrations that clash with my mark. Right?**

That is a different step. In the `clearance` skill of the IP Counsel plugin (`ip-legal`) in anthropics/claude-for-legal, the knockout check examines the proposed trademark itself for intrinsic bars, meaning problems that kill a mark regardless of prior registrations. It tests eight of them: generic, descriptive, deceptive, geographic, surname, false connection, prohibited matter and functional. A generic term, for instance, is one that is the category itself. The knockout check runs before any database search. The hunt for other people's marks comes next, in the similar-marks search, which runs against whatever research tools are connected.